So that a rollback also skips the pooler, edit the files of both releases when you take self-hosted Claude Managed Agents servers off PgBouncer transaction mode and connect them straight to the database. This departs from the usual upgrade rule of changing settings only in the new release's files. Although two sets of files change, the currently running release is the only one to which you apply the change. The value to edit is the servers' connection string, which should now lead to the database itself; Kubernetes deployments keep it in `database.url`.